Two Bedrock entries sit in the `upstreams` list of the Claude apps gateway that Diego maintains for an online retailer: a main one and a fallback. He decides to try the company's content filters on the main entry first and leave the fallback alone. The gateway won't start.

That refusal is deliberate. The `guardrail` block, which applies an Amazon Bedrock guardrail to an upstream's inference requests, must be set on every `bedrock` upstream or on none. With a mix, failover could send a request to a Bedrock upstream that has no guardrail, so the gateway refuses to start.

Diego gives the fallback entry a block too:

```yaml
    guardrail:
      id: gr-abc123
      version: "1"
```

His other option is to remove the block from both entries. The `guardrail` block in `gateway.yaml` requires Claude Code v2.1.281 or later on the gateway server.